**TextToQuant: from a sentence to a graded backtest**

TextToQuant is a plugin listed in the Claude marketplace. It backtests trading strategies, meaning that it runs a strategy's rules against real market data to see how they perform. The strategies are written in plain English, and the result comes back as a graded report with honesty flags.

The process has an input stage and three steps that follow it. The user first describes the strategy in words, covering the asset, the timeframe, the entry and exit rules, and the stops and targets. TextToQuant then parses that description into exact rules, runs the backtest on those rules, and returns the graded report.

Honesty flags are warnings attached to the report. The plugin's listing gives three examples: zero fees, missing stops and thin sample. According to the listing, the flags are included "so a result is never over-trusted." A reader of a TextToQuant report therefore receives both a grade and a note of conditions that should limit confidence in the result.

The plugin's scope is limited to research and education. Nothing is traded inside Claude, and nothing is sold there either. Backtest runs are billed from the same plan and credits as the user's TextToQuant account.